**Fetching a user's AI call summary from Zoom Phone**

The detail of a user's AI call summary in Zoom Phone comes from GET `/phone/user/{userId}/ai_call_summary/{aiCallSummaryId}`. Note the segment `user` with no final s. Neighboring per-user calls, such as GET `/phone/users/{userId}/call_logs`, spell it `users`. The Zoom plugin in Anthropic's knowledge-work-plugins repository lists the singular path under Call Logs in its Zoom Phone API reference and gives the operation ID as `getUserAICallSummary`.